**Q: Changed one line, the model, to `claude-opus-5-5`, and now every computer use request returns 400. Why?**

Look at the tool version in your `tools` array. Some models accept only the `computer_toolset_20260801` toolset and reject earlier versions of the computer use tool with a 400 error, and Claude Opus 5.5 on the Claude API is one of them. If your request still sends `computer_20251124` or `computer_20250124`, that explains the failure.

Integrations built on either version can be migrated to the toolset, which is declared like this and needs no beta header:

```json
{"type": "computer_toolset_20260801"}
```

Review your response handling as well. Toolset calls arrive as `tool_use` blocks whose `name` is a member tool such as `left_click`, and they carry `"toolset_name": "computer"`.